The sync preview in the Claude Enterprise admin console shows what a SCIM sync will do before anything applies. It appears automatically when an admin resyncs manually or saves a mapping change. The preview lists how many members the sync will add, remove or modify, and how recent the directory data is. If the numbers don't match expectations, for example far more removals than people who actually left, the admin should cancel the sync and check the identity provider (IdP) directory and group mappings before continuing.